The lookback in Claude's prompt caching searches behind a request's cache breakpoint, the block marked with `cache_control`, for something to reuse. It finds only entries that earlier requests wrote at their own breakpoints; it does not discover stable content that merely sits behind the breakpoint. Cache writes occur only at the breakpoint, so if that block changes on every request, the prefix hash never matches.